A habit from old scripts leads the builder of a garden-center stock chatbot to tack his monitoring key onto the end of a URL. He is about to do the same while connecting Claude API traces to his observability platform.

On a Claude OpenTelemetry destination, the endpoint that receives the API's spans, credentials go only in header values. The place for them is the **Request headers** field, which holds the headers that the Claude API sends with each request to the platform. The platform's API key header is the typical entry, for example a header named `authorization` with the value `Bearer YOUR_OBSERVABILITY_API_KEY`.

He should keep his own copy of the key before clicking save, because the Claude Console doesn't show header values again after the destination is saved.